**Where a hard limit can be enforced**

Enforcement is the reason to move a hard limit out of a prompt and into a tool. When a rule written in an agent's prompt is really a hard limit, a tool is the place where it can be enforced, so that is where the rule belongs. This guidance comes from Step 0 (Audit) of the skill in Anthropic's single-agent-loop-kit repository, which has Claude flag these rules during its read of the prompts. The audit only records them, since nothing in the code changes during that step.